A game-studio engineer named Siobhan has an MCP tool that rebuilds art assets. It asks two questions: "Proceed with the rebuild?" before any work starts, and "Which texture version?" partway through. She wants to know whether both are asked the same way.

They are not. The Model Context Protocol (MCP) Tasks Extension proposal SEP-2663 (created 2026-04-27, status Final) divides them by timing around the `CreateTaskResult`, the handle that a server returns when it runs a tool call asynchronously as a task. A server that needs client input before returning the `CreateTaskResult`, for example to decide whether to proceed, uses the SEP-2322 multi round-trip request flow on the original request. A server that needs input during task execution uses the task mechanism: `inputRequests` delivered through `tasks/get`, and `inputResponses` sent through `tasks/update`. Siobhan's confirmation takes the first route and her texture question the second.

For requirements changed since finalization, the current MCP specification applies.